You.com planned, at the time of Anthropic's customer story on the company, to enhance its platform with the latest AI capabilities, focusing on customization and multi-agent systems. CTO Bryan McCann explained the direction: "We're starting to make it multiplayer, allowing people to configure, create, and share custom agents using the model of their choice." You.com's platform offers several large language models, including Claude.